**Seeing the net gap per asset**

A per-asset view of reconciliation gaps comes from collapsible groups whose headers carry the net fiat gap, in blue or red depending on sign, next to the number of rows. The asset is identified by its name, its list of platforms and an avatar: purple tint, 36×36px, two letters drawn from the symbol. Every group is expanded when the page first appears, and the entire header is the click target for closing or reopening it. This grouping belongs to the HTML dashboard from tres-recon-gaps, a skill in the TRES Finance plugin for Claude Code.